A construction firm's site assistant lets Claude order concrete, and the spec has three lines: a foreman approves each order, every step goes to the firm's own log format, and deliveries are booked only when the day's schedule allows it.

For a custom-tool agent on the Claude Messages API, the usual default is the SDK tool runner (beta), which calls the API, executes your functions and repeats until Claude stops calling tools. This spec, though, matches the three cases for which Anthropic's tool runner documentation recommends a manual agentic loop:

1. Human-in-the-loop approval (the foreman).
2. Custom logging (the firm's log).
3. Conditional execution (the schedule rule).

In the manual loop, your code sends each request, runs tools only when `stop_reason` is `tool_use`, appends the full `response.content`, and returns each `tool_result` with the matching `tool_use_id`.